**Q: I shuffled the order of the hosts so that my Claude Tag domain entry would count as different, yet I still get a 409. Why?**

Order is ignored. The Claude Tag API (in beta, Claude Enterprise organizations only) returns `domain_already_exists` with status `409` when the Bundle already has a domain entry with the same `match` and the same `action`, however the lists inside `match` are ordered. The message reads:

```text
another Bundle Domain of the bundle has the same match and action
```

The ID of the entry that you collided with is in `error.details.domain_id`. Field names vary by SDK language: C# and Go use `Match` and `Action`, and Rust calls the match field `request_match`.